Every morning a security analyst at an online grocery service opens Claude's Security posture page, compares it with yesterday's notes, and types any differences into the team's alert queue. A developer there has been asked to replace the ritual and is considering a screen scraper.

Scraping isn't necessary, because the Compliance API can get changes on the Security posture page into a SIEM (the security information and event management system where a team collects its events) and into other security tools. The changes then appear beside the other events the analyst already watches.

The integration follows the general Compliance API rules. Endpoints live under `/v1/compliance/*`, every request sends `anthropic-version` with an available version such as `2026-10-21`, and all endpoints share 600 requests per minute per parent organization, or per organization for a standalone Claude Console organization.